A technical writer has drafted a 600-character explanation of when her documentation skill for Claude Code should be used. A colleague tells her that most of it will be cut off.

The colleague is recalling the older limit. Skill descriptions were capped at 250 characters in the skill listing. Claude Code 2.1.105 raised that listing cap from 250 to 1,536 characters, so her 600 characters fit with room to spare.

A cap still exists, and a description longer than 1,536 characters exceeds it. To make that visible, 2.1.105 also added a startup warning that appears when descriptions are truncated. If she keeps expanding the text and passes the limit, Claude Code tells her at launch, and she can shorten the description until it fits within 1,536 characters.